`sandbox.filesystem.ask` (Claude Code v2.1.354 or later) is an array of paths that need approval before sandboxed commands use them. Each entry is either a path string or an object with a `path` field and up to three optional fields:

* `access`: `"write"` blocks only writes.
* `reason`: text for the permission prompt, ignored in project and local settings.
* `yesLasts`: `"session"` removes the choice to save your approval for later sessions.

```json
{ "path": "~/Reports", "access": "write", "yesLasts": "session" }
```